Owen inherited a Go service whose shared request helper adds a dated beta value to every user profile call. After an SDK upgrade, the profile data coming back does not match the types he sees in his editor.

The leftover beta value is the first thing to check. As of version 2.19.0 of the Anthropic Go SDK (anthropic-sdk-go), released on 2026-12-07, passing `user-profiles-2026-08-18` or `user-profiles-2026-09-04` to the user profiles resource returned that older format, which the SDK's types did not describe. In that release, the beta user profiles resource stopped sending a beta value by default and took on the same fields as the generally available resource, plus `policy_attestations`. Owen should search the helper for those two strings and remove them, so that his calls stop asking for the older format.